**What does `Files.Download` give back?**

*I expected a byte slice when fetching a file that Claude's code execution tool produced, but my Go code won't compile when I hand the return value to a write call.*

The Anthropic Go SDK returns an `*http.Response` from `client.Files.Download(ctx, id, anthropic.FileDownloadParams{})`, so the contents are in `file.Body`. Copy that body to your destination and close it afterward. Here `id` is a `FileID` taken from a code execution result block:

```go
file, err := client.Files.Download(ctx, id, anthropic.FileDownloadParams{})
if err != nil {
    log.Fatal(err)
}
out, err := os.Create(id)
if err != nil {
    log.Fatal(err)
}
if _, err := io.Copy(out, file.Body); err != nil {
    log.Fatal(err)
}
file.Body.Close()
if err := out.Close(); err != nil {
    log.Fatal(err)
}
```

This example names the local file after the ID.